**I came across something called WorkOS in the Claude marketplace. What is it for, and which parts of WorkOS does it cover?**

WorkOS is a plugin listed in the Claude marketplace, and its job is to supply integration skills for WorkOS. The listing names seven areas: AuthKit, SSO, Directory Sync, RBAC, Vault, Audit Logs and migrations. It adds API references to that list as well. AuthKit setup gets the most prominent mention, and the other areas are presented as topics the plugin also covers. The plugin can be found at claude.com/marketplace/plugins/workos, where the listing has an "Add to Claude" button.